A cosmetics seller used a disputed name only in one sales channel, yet the letter on her lawyer's desk demands every sale the company has made. The lawyer wants to know whether that reach helps or hurts the sender.

In receive mode, the cease-desist skill of Anthropic's ip-legal plugin (claude-for-legal repository) has Claude check an incoming cease-and-desist letter for overbreadth, which means demanding more than the conduct warrants. Its examples include wanting all sales when only one channel touched the right, and wanting the mark transferred when the registration would at most cover re-labeling. The skill notes that overbroad demands weaken the sender's leverage and strengthen a §43(a)(1)(B) or unclean-hands counter. This check is part of a structured read of the assertion rather than a legal opinion.